**Q: I figured I'd post a join link for our Claude organization in the staff channel, and it would simply stop working when we hit our seat limit. Is that how it works?**

Don't count on that. After your purchased seats are all used, each additional person who joins through the invite link can add a paid seat automatically. To stay within your seat count, invite by email under Organization settings > Members instead.

The link itself is found under Organization settings > Organization and access. Its default depends on the plan: on for Claude Team, off for Claude Enterprise. If your organization uses SSO (single sign-on), the invite link isn't available at all.